Jeff Wang of Windsurf described trying the company's Claude-powered coding platform on colleagues with no coding background. "I had our recruiters who've never programmed try it. They started building games right away. It just worked," he said in Anthropic's case study. Wang added that it gets all the right libraries, creates the files and folders, and even writes the documentation.